**Our API gateway logs request headers but not bodies, while the app logs the parsed payload. Can I join those two logs for Claude Managed Agents webhooks?**

You can, because the `webhook-id` header and the top-level `id` in the JSON body are the same value. If the payload has `"id": "whe_9d5c1f7e..."`, the `webhook-id` header on that delivery reads `whe_9d5c1f7e...` too. In the Python SDK, `event.id` on the object returned by `client.beta.webhooks.unwrap()` gives you the body's copy.

Expect the join to be one-to-many at times. The ID belongs to the event rather than to the delivery, so every retry of one event shows up in the gateway log under the same `webhook-id`. Make sure you join on the outer `id`, not the deprecated `data.id`.